Four values describe a meeting in the JSON reply of the Zoom plugin's example webhook server: the meeting's ID, its topic, its start time and its join URL.

```javascript
meeting: {
  id: meeting.id,
  topic: meeting.topic,
  start_time: meeting.start_time,
  join_url: meeting.join_url
}
```

They come from a Zoom REST API call, `GET https://api.zoom.us/v2/meetings/{meetingId}`, authorized with the header `Authorization: Bearer <token>`. That call is wrapped in a function named `getMeetingDetails`, part of Pattern 1 (REST API + Webhooks) in "Retrieve Meeting Details and Subscribe to Events", a guide in the partner-built Zoom plugin of the anthropics/knowledge-work-plugins repository.